Text chunking, embeddings, reranking, contextual retrieval, multi-index architectures, and hybrid search that uses BM25 are the techniques Claude Academy teaches for implementing production RAG (retrieval augmented generation) systems in its Amazon Bedrock course. They are spread over 10 lessons. A developer looking for them should open "Claude with Amazon Bedrock" and go to the module titled "Retrieval Augmented Generation".